An engineer spends an afternoon checking the scoring setup for a real-estate listing writer built on the Claude API. The cases look right, the harness runs cleanly, and the grader behaves. He worries that an empty report will look lazy and starts drafting nitpicks to fill the page.

He should delete them. An eval audit, the check that an eval is sound before it is trusted to compare models, prompts or configurations, can find nothing wrong, and that is a valid result. Concerns should not be manufactured to pad the report.

The right report says plainly that things are fine. The engineer writes that he reviewed task design, harness design, metrics hygiene, grader design and whether the eval can detect the change the team is after, and that he found no problems. The team can then go ahead with its prompt comparison.